**I'm brand new to connecting things to Claude, and I keep seeing "remote connector" and "desktop extension." If I have no strong reason either way, which one should I start with?**

Start with a remote connector. Remote connectors link Claude to a tool through the web, they make up most of Claude's connectors, and they are the default choice because they work wherever you use Claude: web, mobile, Cowork, Claude Desktop and Claude Code. Switch to a desktop extension, which runs locally through the Claude Desktop app, when the tool lives on your computer, needs OS-level access or has no cloud version. Extensions are limited to Claude Desktop and Claude Code.